**Claude Sonnet 5 runs our desktop automation agent with thinking off and a required tool call on each turn. How much of that survives on Claude Opus 5.6?**

All three parts of that design change in your Messages API code:

1. Remove the `disabled` thinking type.
2. Replace forced tool use, where the request requires a tool call, with `auto`.
3. Move computer use to the toolset, and update your agent loop to match.

The same three steps apply when migrating to `claude-opus-5-6` from Claude Opus 5, 4.8, 4.7, 4.6, 4.5, or 4.1. If a step changes your `tools` definitions, introduce it in new conversations, because a running conversation might need its failing blocks dropped.